Strategic Priorities & Management Commentary, part of the S&P Global plugin's Sales/BD (business development) tear sheet, is not an earnings recap, and it must not reuse the bullets of the plugin's equity research tear sheet. It extracts 3-5 strategic themes, each with a thematic label and supporting data points. Every bullet should answer one question: "What does this company care about right now, and what evidence supports it?" The reasoning is that a sales rep who knows what the CEO is talking about can align the pitch.